# Reading a request log: one indexing job, three messages

This log comes from an application using async tools on the Claude API (supporting model, wait tool `wait_20261101` in `tools`). A custom tool call with ID `toolu_01` was made async by a *running result*; everything sent for it afterward is a *late result*.

**10:00:00.** The request with the running result goes out.

**10:00:02.** The job emits "Shard 1 indexed." The request is still in flight, so the output is queued. Sending it in an extra `user` message would not work: consecutive `user` messages are merged by the API, and only a response from Claude separates two results of one call.

**10:00:03.** A second output, "Shard 2 indexed.", joins the queue.

**10:00:05.** Claude's response calls `wait` as `toolu_02`. After a response with tool calls, a late result travels in the message that answers those calls. (A response with a server tool call or MCP connector call that has no result yet is handled separately.) A message allows one result per call, so the queued texts become one block, split by a line break and carrying the newest output's `status`:

```json
{
  "role": "user",
  "content": [
    { "type": "tool_result", "tool_use_id": "toolu_02", "content": "A result arrived." },
    { "type": "tool_result", "tool_use_id": "toolu_01",
      "content": "Shard 1 indexed.\nShard 2 indexed.", "status": "running" }
  ]
}
```

Joining applies to late outputs only. The first shard's line could not have been merged into the call's first running result.

**10:04:40.** Claude has called `wait` again, and the job completes. The next `user` message answers that wait call and adds a block that points at the original call through its `tool_use_id`. Being final, it needs no `status`:

```json
{ "type": "tool_result", "tool_use_id": "toolu_01", "content": "All shards indexed." }
```